**How many clouds can PHP code use to reach Claude?**

Counted by vendor the answer is three, and counted by offering it is six. AWS contributes three offerings: Amazon Bedrock through `bedrock-mantle`, Amazon Bedrock through `bedrock-runtime`, and Claude Platform on AWS. Google Cloud adds two, because Claude Models on Google Cloud exists as Google managed and as Anthropic managed. Microsoft Foundry is the sixth. Support for Claude Platform on AWS and for the Anthropic managed Google Cloud offering is in beta. Together these are the platform integrations of the Anthropic PHP SDK, available alongside direct use of the Claude API.